Nonprofits using a grant-writing tool attach anywhere from one to forty past proposals. To learn how big a bundle is, the tool sends it to Claude as a trial run and reads the `usage` field of the response. The number arrives only after the request has already been made.

Claude Platform has a tool for the earlier moment: the token counting API estimates a request's tokens before the request is sent. The `usage` field serves a different purpose, which is reporting what a request actually consumed.

The developer can get the estimate first and compare it with the model's context window, the space that holds everything in the request plus Claude's output. That window is up to 1M tokens, depending on the model. If the estimate leaves too little room for the drafted proposal, the tool can ask the user to drop attachments.